**Can my MCP server pick which model answers its sampling request, or say that it cares more about quality than cost?**

It can state preferences, while the client keeps control over model selection. A Model Context Protocol (MCP) `sampling/createMessage` request, which asks the client for a language model generation, accepts a `modelPreferences` object in its `params`. That object can hold `hints`, an array of objects with a model `name`, plus the numeric fields `costPriority`, `intelligencePriority` and `speedPriority`:

```json
{
  "hints": [{"name": "claude-3-sonnet"}],
  "costPriority": 0.3,
  "intelligencePriority": 0.8,
  "speedPriority": 0.5
}
```

Sampling is deprecated as of protocol version `2026-07-28`, and existing implementations SHOULD migrate to integrating directly with LLM provider APIs.